`/hookify:list` is a slash command in the hookify plugin, which Anthropic publishes in its claude-plugins-official GitHub repository. Its job is to show every hookify rule configured in the current project. A hookify rule is a lightweight markdown file with YAML frontmatter that defines a pattern to watch for and a message to show when that pattern matches. The command's definition is stored at `plugins/hookify/commands/list.md`, and users invoke it by typing:

```
/hookify:list
```